Enterprise Frontier Safeguards (EFS, in beta) has one bucket requirement that always applies and one that depends on the platform. Every EFS workspace needs a Safety data bucket, located in your own cloud account, for encrypted prompts, responses, and model reasoning. Claude Platform on AWS and Claude Models on Google Cloud (Anthropic managed) additionally require a Case bucket, where Anthropic sends readable Transcripts and Safety Cases.